**Decision guide: is Claude Opus 5.6 the right model?**

Picking a Claude model comes down to balancing three things: capabilities, speed, and cost. Claude Opus 5.6 is the model to start with for most workloads, and the current lineup shows what you trade by moving away from it.

| Model | Comparative latency | Base price per million tokens (input / output) |
| :-- | :-- | :-- |
| Claude Fable 5.2 | Moderate | $8 / $40 |
| Claude Opus 5.6 | Moderate | $4 / $20 |
| Claude Sonnet 5.6 | Fast | $2 / $10 |
| Claude Haiku 5.5 | Fastest | From $0.10 / $0.50 |

**If capability on long jobs matters most,** note that Claude Opus 5.6 is built for long-running agentic coding and knowledge work, including multihour autonomous coding agents and large-scale refactoring.

**If speed or cost dominates,** Claude Sonnet 5.6 and Claude Haiku 5.5 are both rated faster and priced lower.

**If you want to compare candidates in code,** use the Models API. It lets a program look up the limits and capabilities of a Claude model.

**If someone asks how the model was assessed for safety,** point them to the Claude Opus 5.6 system card. That document is where Anthropic records its safety evaluations of the model and its deployment decisions.

**Once you have chosen,** you name the model with its ID, which on the Claude API is `claude-opus-5-6`. Claude's identification and versioning scheme involves model IDs, aliases, and pinned snapshots, and Anthropic's guide "Model IDs and versioning" explains how they work.